A game developer runs two side projects and wants a separate chat bot for each, with their settings kept in different folders.

The Telegram plugin for Claude Code, from Anthropic's claude-plugins-official repository, stores its settings in a state directory. The default is `~/.claude/channels/telegram`, and it can be overridden for multi-bot or per-project setups. The `/telegram:configure` skill resolves the path first:

```bash
echo "${TELEGRAM_STATE_DIR:-${CLAUDE_CONFIG_DIR:-$HOME/.claude}/channels/telegram}"
```

`TELEGRAM_STATE_DIR` takes priority and is used as the whole path. Without it, the path is `channels/telegram` under `CLAUDE_CONFIG_DIR`. If neither variable is set, the base is `$HOME/.claude`. The developer can give `TELEGRAM_STATE_DIR` a different value for each project, and the skill then uses the printed path for all its later steps.